Marta teaches a web development course and likes to watch every change Claude Code makes to her example repository. She is curious about an experimental option, Code Mode, where Claude writes JavaScript that performs many tool calls in one go, but she worries that bundling calls into a script means they slip past her approval.

Her permission mode protects her habit. Auto mode treats Code Mode specially, with a classifier reviewing each piece of code as a whole. In the other permission modes, Claude Code prompts her for each tool call in the code that would prompt her in that mode. If Manual mode would ask before a given shell command, it asks when Claude's JavaScript makes that call too. A mode such as `bypassPermissions`, which rarely asks, can still let code run from start to finish without a prompt.